An IT administrator at a nonprofit has confirmed that last month's board meeting recording now sits in the organization's own storage bucket. He sees no reason to keep a second copy in Zoom's cloud and wants a script to remove it.

According to the Recording Download Pipeline guide in the partner-built Zoom plugin (anthropics/knowledge-work-plugins), a meeting's cloud recordings are removed after a successful upload with a DELETE request to `https://api.zoom.us/v2/meetings/{encodedUuid}/recordings`. Here `encodedUuid` is the meeting's UUID after URL encoding, which the guide's function applies twice. The request is authorized with a Bearer access token in the `Authorization` header. Deleting from Zoom is an optional last step in the guide's workflow, and the example sends the recordings to trash.

```javascript
async function deleteZoomRecording(meetingUuid) {
  const encodedUuid = encodeURIComponent(encodeURIComponent(meetingUuid));

  await axios.delete(
    `https://api.zoom.us/v2/meetings/${encodedUuid}/recordings`,
    {
      params: { action: 'trash' },
      headers: { 'Authorization': `Bearer ${accessToken}` }
    }
  );
}
```